**Where the Zoom plugin documents webinar management**

Creating and managing Zoom webinars from code calls for a set of endpoints, some type values and the right scopes. The partner-built Zoom plugin, which helps plan, build and debug Zoom integrations with Claude, collects these in one place. Within the anthropics/knowledge-work-plugins repository on GitHub, the plugin's rest-api skill carries them in its REST API webinars reference, found at `partner-built/zoom-plugin/skills/rest-api/references/webinars.md`.